`com.anthropic.models.messages.MessageCreateParams` is the Anthropic Java SDK class that describes a Messages request to the Claude API. Its builder is chained call by call: `maxTokens` takes the token limit, `addUserMessage` adds the user's text, `model` takes a constant from `com.anthropic.models.messages.Model`, and `build()` produces the finished object.

```java
import com.anthropic.models.messages.MessageCreateParams;
import com.anthropic.models.messages.Model;

MessageCreateParams params = MessageCreateParams.builder()
    .maxTokens(1024L)
    .addUserMessage("Hello, Claude")
    .model(Model.CLAUDE_OPUS_5_6)
    .build();
```

The limit in this example is written as the `long` literal `1024L`.